The supplier bid comparison is one of three reports in Claude for Manufacturing that get a short summary reply when the full page has been written. The plugin's shared reply rules map the summary's slots onto sourcing. Its headline is the provisional recommendation and that recommendation's main tradeoff. Its exceptions are the requirements still open before an award, and its waiting decision is the next-step question.